# Worked example: which credential does a Java SDK v3 client use?

The Anthropic Java SDK v3 calls Claude API version `2026-10-21`. Its builders accept at most one of `apiKey`, `authToken` and `configurationProvider`, and their `fromEnv()` method can look up a credential when none is set. That lookup stops at the first hit among `ANTHROPIC_API_KEY`, `ANTHROPIC_AUTH_TOKEN`, `ANTHROPIC_PROFILE`, the workload identity federation variables and the active profile on disk.

**Case 1: both variables are set, and the builder only calls `fromEnv()`.** The key comes first in the order, so it is used. One warning is written to `System.err`.

**Case 2: `ANTHROPIC_API_KEY` is an empty string and `ANTHROPIC_AUTH_TOKEN` has a value.** v3 treats the empty key as unset and picks the token. v2 took the empty value as the key. The `anthropic.apiKey` and `anthropic.authToken` system properties count as environment too, and the same rule about empty values applies to them.

**Case 3: `ANTHROPIC_API_KEY` is set and the code supplies a token.**

```java
AnthropicClient client = AnthropicOkHttpClient.builder()
    .fromEnv()
    .authToken(authToken)
    .build();
```

Only the token is used. Swapping the two calls changes nothing: `fromEnv()` contributes no credential once the builder has one. In v2 a key or token that it found might have been sent in addition, or in place of yours.

**Case 4: the code sets `apiKey` and `authToken`.** No client results, because `build()` throws an `IllegalStateException` that names both. Had one of them been `null` or an empty `Optional`, it wouldn't have counted. These rules hold for the `AnthropicOkHttpClient`, `AnthropicOkHttpClientAsync` and `AnthropicBackend` builders alike.